**My understanding is that once Webull is connected to Claude, I can check my own balance and holdings, not just public market data. Have I got that right?**

Yes. The Webull plugin in the Claude marketplace connects your Webull account to Claude, and it includes three account tools: `get_account_balance`, `get_account_list` and `get_account_positions`. Their names point to balances, the list of accounts and positions, respectively. The listing describes the same ability in plain terms by naming account balances and positions among the things you can ask about in conversation, and it counts portfolio visibility among the features it claims for Webull MCP.